**Question:** What does the payload look like for putting a spend limit on a Claude Managed Agents deployment? And must it be there from the start, as with sessions?

**Answer:** Use the same `budget` object a session takes. A deployment accepts it on create and on update, so it doesn't have to be present from the start, whereas a session can only have a budget attached at creation.

```json
{
  "budget": {
    "type": "limit",
    "max_list_cost": { "amount": "2000", "currency": "USD" }
  }
}
```

Watch the unit: `amount` is a string of whole US cents, so `"2000"` means $20, not $2,000. `type` is always `"limit"`, and `USD` is the only supported currency. Budgets are in beta and require the `managed-agents-2026-04-01` header. The cap applies to each session the deployment starts.